A payments startup runs a loop that connects a new Claude setup to every engineering channel in Slack. Forty channels succeed, but the incident-response channel returns `400` on every try. Retrying makes no difference.

If an on-call setup manages that channel, this response is expected from the Claude Tag API (beta, Claude Enterprise organizations only). The loop is attaching a Bundle, a named configuration with instructions, to each channel. Attach and detach requests both return `400` in two on-call cases: when the Bundle is the on-call Bundle, and when the Slack channel or workspace is one that an on-call setup manages.

The fix is to leave those out of the automation. The loop should skip channels and workspaces under an on-call setup, and it should never try to attach or detach the on-call Bundle. A matching teardown script needs the same exclusions.